The tool loop in a genealogy research app has reached the step where it records Claude's last turn before returning an archive lookup. The developer wonders whether the brief notes shown to users belong in that history.

They do. Those notes are progress updates, which Claude Opus 5.5 writes between tool calls, each in its own thinking block. The text that users read is a summary. Returning the block hands Claude its complete note on the following request, so the entire response goes into `messages`, as with any thinking block. In the Python SDK, where `response` comes from `client.beta.messages.create`:

```python
messages.append({"role": "assistant", "content": response.content})
```

The tool result follows in a user message. Showing the updates is a Messages API beta that needs `thinking.display` set to `"updates"` and the beta `thinking-display-updates-2026-08-18` on every request.